A short legal consult held before the termination meeting is consistently worth more than defending a claim after the termination, and employment is one of the practice areas where this holds. That is the position asserted by the `termination-review` skill in Anthropic's employment-legal plugin (claude-for-legal repository). The skill offers it at the end of the message it shows to non-lawyers, when it asks whether an attorney has reviewed the planned termination.